State and municipal grant portals are described by the grant-rfp-writer skill in Anthropic's Small Business plugin as smaller, less competitive and frequently a better fit for a small organization than federal money. The skill's opportunity-sources reference also lists corporate and community foundations. It says these run local giving programs that are often relationship-driven rather than competitive.